**Self-test: name the permission**

These exercises cover Google Cloud IAM for Claude Models on Google Cloud (Anthropic managed). Permissions from the `claude.googleapis.com` service are written as `resource.verb`, for example `messages.create`.

1. How many permissions and routes are there, and which verbs are read-only?
2. A model picker calls `GET /v1/models` and then `GET /v1/models/{model_id}`. Which permissions does it use, and which predefined roles have them?
3. A tool downloads `GET /v1/skills/{skill_id}/versions/{version}/content`. Does it need more than `roles/claude.viewer`?
4. A script calls `DELETE /v1/skills/{skill_id}/versions/{version}`. Which permission applies?
5. An analyst needs `usageAnalytics.list`. Is `roles/claude.user` enough?

**Answers**

1. There are 74 permissions across 118 routes, and `get` and `list` are the read-only verbs. An organization might not have every route available.
2. The first call uses `models.list` and the second uses `models.get`. All three roles hold both: `roles/claude.admin`, `roles/claude.user`, and `roles/claude.viewer`.
3. No. The route falls under `skills.get`, which also authorizes `GET /v1/skills/{skill_id}`, `GET /v1/skills/{skill_id}/versions`, and `GET /v1/skills/{skill_id}/versions/{version}`. Every predefined role has `skills.get`, along with `skills.list` for `GET /v1/skills`.
4. The permission is `skills.update`, which also covers adding a version with `POST /v1/skills/{skill_id}/versions`. The permission `skills.delete` is for removing the skill through `DELETE /v1/skills/{skill_id}`, and `skills.create` is for `POST /v1/skills`. Only `roles/claude.user` and `roles/claude.admin` hold the three.
5. No. `usageAnalytics.list` is checked on the Anthropic organization, as `externalKeys.*` is. Those permissions come with `roles/claude.admin` (Claude Admin), which holds them in addition to everything in `roles/claude.user`.